Devraj owns a print shop and has both a personal and a business mailbox. He likes the emails drafted for a prospective client, but before agreeing he needs to know how many will go, to whom, from which address, and for how long.

The outreach-composer skill in Anthropic's Small Business plugin puts those answers at the end of its output template, under the heading "Before this sends":

```
### Before this sends

<count> messages to <recipient(s)>, from <account>, over <n> days.
<Any contact-confidence warnings.>

Want changes, or should I queue it?
```

Claude fills in the number of messages, the recipients, the sending account and the number of days. It adds any contact-confidence warnings, such as an address that is inferred instead of verified. The closing question leaves the decision with Devraj, because the skill presents a sequence for approval before anything queues.